`stop_details` is the response object that names the policy area behind a Claude Fable 5.2 refusal. Claude Fable 5.2 runs safety classifiers, and when a request is declined, the response carries `stop_details` together with `stop_reason: "refusal"`. The HTTP status is 200 in this case. Read `stop_reason` to detect the refusal, then read `stop_details` to see which policy area fired.